Midway through cutting Claude API costs for a museum audio-guide script writer, the developer notices that measured token usage no longer matches the estimates used to cross several configurations off the list. Those rows were deleted from the tracking sheet.

They should have been parked. In an eval-driven walk over model tiers and effort levels, a cell is pruned when its projected cost is not under c*, the cost of the incumbent passing cell. That verdict rests on a projection, and projections can be wrong: measured errors have run about 2× optimistic and 2.8× too high. Pruning is therefore calibrated deferral, not deletion.

Keep every pruned cell on a deferred list. When projections recalibrate, recompute each one from the tier's token prices and a measured profile at matching effort, and re-admit any cell that now projects under c*.